**A thread stops at its cap on agentic turns**

Seeing "Reached the turn limit" in a Claude Code project means a thread has used all the agentic turns it's allowed. One more message from you lets it continue. To change the cap itself, find where it was defined and either increase it or delete it; the variable responsible is `CLAUDE_CODE_MAX_TURNS`. Claude Code Projects, in which Claude runs each task as a thread, are a public beta on Pro, Max, Ultra, Team, and Enterprise plans.